**Q: I mentioned to Claude last week that our Slack channel likes short answers, and I assumed it would just remember. It didn't. What did I do wrong?**

Claude Tag usually doesn't keep preferences that you mention in passing. To set behavior for the whole Slack channel, meaning every thread and not just yours, tell Claude explicitly to save the rule:

```text
@Claude remember for this channel: keep replies short, and always include a link to the source.
```

The opening "remember for this channel" is a direct instruction to save what follows. Replace the rules after the colon with your team's own preferences and keep the explicit request to remember them.